**Q: Listing a federation rule's workspaces is an organization-level call, so I assume my Admin API key is the right credential. Correct?**

No. The Claude API's List Federation Rule Workspaces endpoint, `GET /v1/organizations/federation_rules/{federation_rule_id}/workspaces`, does not accept Admin API keys. It requires an OAuth access token that carries the `org:admin` scope. Replace the Admin API key with such a token and send it in the `Authorization: Bearer` header. You can obtain one with `ant auth login --scope org:admin`, or from a workload identity federation (WIF) rule.